When a picture lives at a URL, its link cannot be handed to Claude's token counting endpoint, since a `url` source returns `invalid_request_error`. The bytes have to be fetched and embedded as base64. Anthropic's example JPEG plus "Describe this image" measures 1028 input tokens, an estimate, on `claude-opus-5-6` through `client.messages.count_tokens` in the Python SDK.

```python
import base64
import anthropic
import httpx2

image_url = "https://platform.claude.com/docs/images/vision-example.jpg"
image_data = base64.standard_b64encode(httpx2.get(image_url).content).decode("utf-8")

image_block = {
    "type": "image",
    "source": {"type": "base64", "media_type": "image/jpeg", "data": image_data},
}
text_block = {"type": "text", "text": "Describe this image"}

client = anthropic.Anthropic()
count = client.messages.count_tokens(
    model="claude-opus-5-6",
    messages=[{"role": "user", "content": [image_block, text_block]}],
)
print(count.json())  # { "input_tokens": 1028 }
```